Developers working on Claude Models on Google Cloud (Anthropic managed), on Claude Platform on AWS or directly on the Claude API can all have an agent launch sessions on a cron timetable. On each of the three, this capability is offered as a beta. It is the scheduled deployments feature of Claude Managed Agents, and the header value to use for it is `managed-agents-2026-04-01`.